**Q: I wrote `*.md` in a Claude Code rule's `paths`, expecting only top-level markdown files, but it fires for nested docs too. Bug?**

No, that is how it works. In a rule's `paths` field, `*.md` matches `.md` files anywhere under the base directory, just as `**/*.ts` matches `.ts` files anywhere under it. For top-level files only, add a leading slash: `/*.md` matches `.md` files directly in the base directory and skips subfolders.

Two directory patterns are also worth comparing. `src/**/*` covers every file under `src/`, while `src/components/*.tsx` covers only `.tsx` files sitting directly in `src/components/`, not in its subfolders.

The base directory is the one containing the rule's `.claude` folder for project rules, or the session's primary working directory for user-level rules.